A setup script creates an agent in Claude Managed Agents and wants its session to run precisely that configuration, whichever version happens to be the latest when the session starts. The script keeps the agent object and reuses both its ID and its version number in the TypeScript SDK call. `environmentId` holds the ID of an existing environment, and the last two fields are optional.

```ts
const session = await client.beta.sessions.create({
  agent: { type: "agent", id: agent.id, version: agent.version },
  environment_id: environmentId,
  async_tools: { type: "enabled" },
  title: "Hello World Session",
});
```

The object with `type: "agent"` is the pinned form.